**Developer Mode in Claude Desktop**

Developer Mode is the Claude Desktop setting to turn on before debugging an MCP App, an app that Claude renders with a Model Context Protocol (MCP) tool call. To enable it, open **Help > Troubleshooting** and click **Enable Developer Mode**. Claude Desktop then adds a **Developer** menu to the menu bar. With the mode enabled, Developer Tools open from a keyboard shortcut: `Cmd+Option+I` on Mac or `Ctrl+Shift+I` on Windows.